When an agent configuration costs more than another yet earns no better score on the eval, it is called dominated. The cost-versus-quality chart in "Cost Optimization on the Claude API," published in the Claude Cookbook on August 9, 2026, shades the area holding such configurations and labels it "dominated region (costlier, no better)." Bounding that area is a blue staircase showing, for each cost level, the highest mean pass rate reachable for that amount or less, and this staircase is the Pareto frontier.